An auction-house cataloguing tool on Claude Sonnet 5.5 fires small refresh calls while staff photograph each lot. The background job ignores errors, on the theory that a missed ping is harmless.

A missed ping can be expensive. These calls are keep-alive requests that refresh the 5-minute prompt cache on the Claude API; when one times out, the entry can expire and the next turn writes the prefix again. In one of Anthropic's Claude Sonnet 5.5 triage sessions with a 6-minute pause before every turn, 2 of 39 keep-alive requests timed out. The session wrote 214,000 tokens to the cache, against 80,000 to 85,000 in the other two runs, and cost 38% more than the same run's session on the 1-hour setting. The tool should log keep-alive timeouts and compare cache-write totals from the `usage` fields, or use the 1-hour duration when every turn follows such a wait.